A new hire inherits a property-insurance FAQ bot and finds odd code: before each Claude API call, it appends the first few words of the bot's own answer. A comment reads "keeps it on track." She wonders whether the habit still earns its place now that the team runs Claude Sonnet 5.6.

The technique is called prefilling. The application writes the start of an assistant message, and Claude carries on from those words. Model intelligence and instruction following have advanced far enough that most uses of it are no longer needed, so asking for the wanted behavior in the prompt usually does the job.

On Claude Sonnet 5.6 it also cannot stay. From Claude 4.6 models onward, and on Claude Mythos Preview, a prefilled last assistant turn returns a 400 error. Only earlier models still accept one.